**Q: If the task-time equation predicts a speedup, can I ship the change on the strength of the arithmetic?**

Not on arithmetic alone. The Claude API equation, task time = calls × time to first token + output tokens ÷ output speed + everything else, is a first-order approximation. Its job is to tell you the order in which to look at changes. It can't tell you whether a given change works.

Some effects appear only when you measure. A smaller model can finish later than the one it replaced, and a prefetch can delay the first token. Use the equation to pick what to try first, then time the current setup beside the change on the same tasks, and check with an eval that quality held.